The ALL Accor plugin, which searches and books Accor hotels with Claude, takes requests in ordinary language, according to its Claude marketplace listing. The listing invites users to "Ask anything" and offers two examples: "romantic spa hotel in Paris" and "budget stay tonight under €150". It adds that users can compare options, explore the surroundings, and make the booking on ALL.com.